Rosa owns her company's Claude organization. A data engineer on her team holds a secret for an outside service that Claude Code sessions need to call. Rosa does not want to make him an owner just for this, and she wants to follow the handover afterwards.

An agent proxy provisioning link fits. An organization owner generates this one-time link so that a teammate without the owner role can submit a credential into a target agent proxy profile, a named bundle of access policy. The Compliance API activity feed, `GET /v1/compliance/activities`, tracks the flow with five activity types:

- `ccr_agent_proxy_provisioning_link_generated`
- `ccr_agent_proxy_provisioning_link_submitted`
- `ccr_agent_proxy_provisioning_link_enabled`
- `ccr_agent_proxy_provisioning_link_revoked`
- `ccr_agent_proxy_provisioning_credential_rejected`

Rosa passes these values in the `activity_types[]` filter. She keeps paging until `has_more` is `false`, because a page can hold fewer than `limit` activities while more remain.